Mobile apps and single-page apps (SPAs) have no way to keep secrets, which makes them public clients in OAuth terms. To stop their authorization codes from being intercepted, these Zoom integrations must use PKCE, short for Proof Key for Code Exchange. The requirement is stated by the zoom-oauth skill, part of the partner-built Zoom plugin for Claude in the GitHub repository anthropics/knowledge-work-plugins, and explained further in its `concepts/pkce.md` page.